**Briefing: event unions and search result shapes in Claude Managed Agents**

This briefing covers two groups of types in the beta Claude Managed Agents session Events API.

**Sendable events and all events.** Similar names appear in two unions, and a third type supplies the `type` strings:

| Sendable parameters | Session event | `type` value |
|---|---|---|
| `BetaManagedAgentsUserMessageEventParams` | `BetaManagedAgentsUserMessageEvent` | `"user.message"` |
| `BetaManagedAgentsUserInterruptEventParams` | `BetaManagedAgentsUserInterruptEvent` | `"user.interrupt"` |
| `BetaManagedAgentsUserToolConfirmationEventParams` | `BetaManagedAgentsUserToolConfirmationEvent` | `"user.tool_confirmation"` |

The first column belongs to `BetaManagedAgentsEventParams`, the union of event parameters that can be sent to a session. It has four further members, for seven in total. The second column belongs to `BetaManagedAgentsSessionEvent`, the union of every event type in a session. The third column lists values of `BetaManagedAgentsSessionEventType`, which defines the `type` of a session event. The table shows only three entries from each.

**Search results.** Two small objects describe parts of a search result. Text content within a result follows `BetaManagedAgentsSearchResultContent`. Its `type` is `"text"`, and its `text` string has a minimum length of 1, so an empty string does not satisfy it:

```json
{ "type": "text", "text": "Example passage from a search result." }
```

Citation settings follow `BetaManagedAgentsSearchResultCitations`. Its one field, `enabled`, is a boolean that states whether citations are enabled for that search result:

```json
{ "enabled": true }
```